Running sessions on both a Linux workstation and a MacBook, a robotics researcher named Anil wants his TypeScript Agent SDK monitor to separate what he typed from what another agent sent.

Messages from other Claude Code agents have an `origin` with `kind: "peer"`, which identifies the sending agent. That sender is either in-process, meaning a teammate or a subagent, or a cross-session peer, meaning another of his Claude Code sessions.

Cross-session peers require Claude Code v2.1.224 or later on macOS and Linux, and native Windows has its own requirement. Such a peer can run on the same machine, or on another of his machines when its message arrives through Remote Control.

To receive peer messages on the stream, Anil sets the `extraArgs` option to `{ "replay-user-messages": null }`. Without it, he sees a peer message's `origin` only on the result of a turn that the message started.